**Claude can't find its skills after I started `ant beta:worker poll` from my project folder. What did I miss?**

Most likely the working directory. In Claude Managed Agents (beta), a self-hosted worker works in the current directory unless you choose another with `--workdir` on the `ant` CLI or the `workdir` option in the SDKs (`Workdir` in Go). `/workspace` appears throughout Anthropic's self-hosting samples, but the worker doesn't default to it.

Anthropic's cloud sandboxes do keep skills and repositories in `/workspace`. When your worker uses some other directory, update the agent's system prompt so Claude can locate the skill files. To match the samples instead, set the path explicitly, and make sure the directory exists before the worker starts:

```bash
ant beta:worker poll --workdir /workspace
```